In-house counsel who need board or committee minutes drafted in their own house format, rather than a generic one, can get a complete draft built on the pattern of their seed minutes. The same tool spots upcoming board and committee meetings on the calendar, requests the agenda along with any slides or pre-read materials, and covers written consents used in lieu of a meeting. This is the board-minutes skill, shipped in the corporate-legal plugin of Anthropic's claude-for-legal repository on GitHub.